The same organization is named in two formats inside a sample `claude_chat_created` entry from Anthropic's Compliance API Activity Feed: an `org_...` string in `organization_id` and a UUID in `organization_uuid`. The person behind the event is an actor of type `user_actor`, described by `email_address`, `user_id`, `ip_address`, and `user_agent`. That entry is delivered inside an envelope shaped `{"data": [...], "has_more": ..., "first_id": ..., "last_id": ...}`, and on the sample one-item page the values of `first_id` and `last_id` match.